**Q: Many users run our Python agent with the same preset system prompt, yet they don't seem to share prompt cache hits. Anything in the Claude Agent SDK for that?**

Look at `exclude_dynamic_sections`. Version 0.1.57 of the Claude Agent SDK for Python added this option to `SystemPromptPreset`, the type used for preset system prompts, specifically to enable cross-user prompt cache hits.

The dynamic sections in question are the parts that differ per user: the working directory, memory and git status. The option moved those per-user sections out of the system prompt, which allowed the prompt to hit the cache across different users. It needs SDK version 0.1.57 or later.